**Q: Could someone walk me through what actually happens if I ask Claude in a Slack channel to check my Google Calendar?**

With Google Calendar connected on your claude.ai account as a personal connector (one of your own tools), you post this in the channel:

```
@Claude find a free 30-minute slot on my calendar Thursday afternoon
```

Claude Tag replies in the thread with a prompt that only you can see, asking whether it may use your connectors for this request. You choose **Allow with review**. Claude then reads your calendar using your account's access and shows you the slot it found. Once you approve that slot, Claude posts it to the thread. A teammate who posts the same message never gets your calendar; Claude can offer to use the one on their own claude.ai account.